**What a service account lookup may leave out**

When a request retrieves a service account (an organization's named non-human identity) by ID from the Claude API, two headers may be sent or omitted. One takes a string value such as `2026-10-21` and is named `anthropic-version`. The other takes an array of AnthropicBeta values and is named `anthropic-beta`. Both are marked optional on the beta Get Service Account endpoint, whose route is `GET /v1/organizations/service_accounts/{service_account_id}`.